After wiring up template retrieval in her research assistant, Aisha assumed she still had to assemble a conversation out of whatever the server sent back. She started sketching code to wrap the text into turns before handing it to Claude.

That assembly step is already done for her. Her assistant is an MCP (Model Context Protocol) client written in Python, and it fetches prompts with this method:

```python
async def get_prompt(self, prompt_name, args: dict[str, str]):
    result = await self.session().get_prompt(prompt_name, args)
    return result.messages
```

The `messages` that `get_prompt` returns form a conversation that is ready to be fed directly into Claude. The arguments Aisha supplied have already been interpolated into the prompt by the server's prompt function, so she can take the returned messages and send them on.